**Will a dispatcher see more than he should?**

An IT lead at a distribution company is reviewing a request from a dispatcher who wants to connect Claude to the company's fleet data. Her question is whether the connection would show him information beyond his normal view.

The Samsara MCP plugin's listing in the Claude marketplace addresses this under access and privacy. Users sign in with their Samsara account using OAuth. Access then follows the user's Samsara role-based permissions, meaning the permissions attached to that person's role. As the listing puts it, "Claude only sees what you can already see in the Samsara dashboard."

The dispatcher would therefore sign in with his own Samsara account, and what Claude sees would be limited to what his role shows him in the dashboard. An administrator must also enable MCP access for the organization.